A harness that prunes duplicate reminders from its history can damage a Claude Fable 5.1 conversation: the thinking blocks generated after a removed or reworded reminder become invalid, since the change edits earlier turns. The safe pattern only adds, with a new copy each turn and the previous ones untouched. Nothing is saved by pruning, as cleared copies cost no input tokens. This warning covers turn-scoped system messages, the beta `role: "system"` entries with `clear_at: "next_user_message"` that need the header `mid-conversation-system-clear-at-2026-08-21`.